**A sweeper for dangling stages**

A language-learning app has an agent generate and review lesson drills in stages. Worried about jobs that die midway, the developer wrote a sweeper that closes any stage still marked "in progress," and he publishes a stage's drills as soon as it closes.

The job is a workflow run in Claude Managed Agents (beta), the execution of a program that the agent wrote to run many agents, and its stages are phases. The sweeper is unnecessary. Every phase that starts gets a `workflow_run.phase_ended` before the run's `workflow_run.status_ended`, because the run's end closes any phase that is still open.

The publishing rule is the real bug. `workflow_run.phase_ended` arrives both when the workflow leaves a phase and when the run's end closes it, and it doesn't say whether the phase's work completed. The app should mark the stage "closed" and not publish on that event alone.